**`max_tokens` and streaming in the Anthropic Python SDK**

`max_tokens` should not be set to a large value on a request that doesn't stream. The risk lies in the network: some networks might drop a connection that stays idle for a certain period. If that happens, the Claude API request can fail or time out without any response from Anthropic arriving. For longer-running requests made with the Anthropic Python SDK, consider the streaming Messages API.